**Q: A customer question we get a lot needs a multi-step walkthrough to answer. That's still an FAQ in /kb-article, right?**

No. The `/kb-article` skill in Anthropic's customer-support plugin says that if the answer needs a walkthrough, the article is a how-to, not an FAQ. An FAQ is a quick answer to a common question. Its title is the question in the customer's words, and a direct answer of 1-3 sentences follows. The skill says to answer in the first sentence, and to group related FAQs and link between them.

```
# [Question — in the customer's words]

[Direct answer — 1-3 sentences]

## Details
[Additional context, nuance, or explanation if needed]

## Related Questions
- [Link to related FAQ]
- [Link to related FAQ]
```